**Inside `helm install`: the setup hook of the MCP tunnel chart**

Anthropic's Helm chart for MCP tunnels on Claude Platform (a research preview feature) puts the tunnel stack on a Kubernetes cluster as one Deployment. One command installs it, and that command is identical whether the chart uses programmatic access or manually supplied credentials:

```bash
helm install mcp-tunnel \
  oci://us-docker.pkg.dev/anthropic-public-registry/charts/mcp-tunnel \
  --version 2.1.0 \
  --namespace mcp-tunnel --create-namespace \
  -f values.yaml
```

What follows the command depends on the mode. Programmatic access means that a piece of the chart called the setup component authenticates to the Tunnels API through Workload Identity Federation, using a federation rule scoped to `workspace:manage_tunnels`. Helm runs this component as a pre-install hook Job. The terminal therefore waits: `helm install` does not return until the Job has finished. Once the Job succeeds, Helm removes it without being asked, so an operator who looks for it afterward will not find it.

The value of `tunnel.id` in `values.yaml` decides which tunnel the release attaches to. An ID from the Claude Console (`tnl_...`) attaches it to an existing tunnel. An empty string tells the setup component to create one. The new tunnel lands in whichever workspace the federation rule targets, which is the organization's default workspace unless `api.wif.workspaceId` names another. The component then writes the tunnel's ID and its domain into the Kubernetes Secret `mcp-tunnel`.

That stored ID matters later. The setup component runs again during upgrades and during tunnel token rotation, and each time it picks up the ID already held in the `mcp-tunnel` Secret. A second tunnel is never created, even though `tunnel.id` is still empty.